The renewal-watcher agent in the commercial-legal plugin of Anthropic's claude-for-legal repository runs the renewal-tracker skill on a schedule, weekly by default. Its primary output is Mode 2, the "coming up" report of approaching cancel-by deadlines. The agent posts that report to the channel named under `## House style`, in the entry for where work product goes, in the plugin's config file `~/.claude/plugins/config/claude-for-legal/commercial-legal/CLAUDE.md`.